A newsroom's research tool runs from a scheduled shell script that wakes up, checks what the agent has done, and exits. Holding a live connection open doesn't suit it. Claude Managed Agents (beta header `managed-agents-2026-04-01`) lets a client poll a session's events as an alternative to streaming them: a plain GET to `/v1/sessions/$SESSION_ID/events`. The next page of events is fetched with the `page` query parameter.

```bash
HEADERS=(
  -H "Content-Type: application/json"
  -H "x-api-key: $ANTHROPIC_API_KEY"
  -H "anthropic-version: 2026-10-21"
  -H "anthropic-beta: managed-agents-2026-04-01"
)

# Get all events
curl https://api.anthropic.com/v1/sessions/$SESSION_ID/events \
  "${HEADERS[@]}"

# Next page
curl "https://api.anthropic.com/v1/sessions/$SESSION_ID/events?page=page_abc123" \
  "${HEADERS[@]}"
```

The HTTP method matters, because the same path does two jobs. GET reads events, while POST sends new ones such as `user.message`. The streaming version lives at `/v1/sessions/$SESSION_ID/events/stream`.